A fresh subagent is spawned for a hill-climbing round on a Claude-powered app, so it has to be told the round's goal and limits. If the round aims to cut cost while quality holds, the subagent learns that cost is the target, that lower is better and that quality is a guardrail metric which must not regress. It also receives the list of what is off-limits and the rough noise floor, or chance movement, on the target metric. These four items go into the analyzer prompt.